**Test plan: verifying a one-call Claude calendar script by hand**

*Scope.* A Python script using the Anthropic SDK offers `claude-opus-5-6` one tool, `create_calendar_event`, and makes two Messages API requests: one with the user's message, and one returning the tool's result.

*Settings.* Both requests pass `model="claude-opus-5-6"`, `max_tokens=1024`, `tools=tools` (the list holding the tool definition) and `tool_choice={"type": "auto", "disable_parallel_tool_use": True}`.

*Prompt.* "Schedule a 30-minute sync with alice@example.com and bob@example.com on Monday, March 30, 2026 at 10am."

*Stub.* No calendar is contacted. The script returns the hardcoded value `{"event_id": "evt_123", "status": "created"}`, which keeps the run self-contained; production code would call a calendar API at this step.

*Checks.*

1. The first response has `stop_reason` equal to `"tool_use"`, meaning Claude has paused for the calendar result.
2. The tool call is located by type. Text blocks might come before it, so a check that indexes the first element of `content` is unreliable.
3. The call's `input` resembles the expected output: title `'Sync'`, `start` `'2026-03-30T10:00:00'`, `end` `'2026-03-30T10:30:00'`, and both addresses in `attendees`.
4. The second response has `stop_reason` equal to `"end_turn"`.
5. Its text block confirms the booking. The expected wording is "I've scheduled your 30-minute sync with Alice and Bob for Monday, March 30 at 10am."

With the two responses stored as `response` and `followup`, these lines print everything the checks need:

```python
print(response.stop_reason)
call = next(block for block in response.content if block.type == "tool_use")
print(call.name, call.input)

print(followup.stop_reason)
answer = next(block for block in followup.content if block.type == "text")
print(answer.text)
```

The same scan serves checks 2 and 5; only the block type changes, from `"tool_use"` to `"text"`.